Links and sources help in some support chats, namely those where the customer could benefit from additional information. A Claude support chatbot should supply relevant ones in 80 percent of such interactions, so ten chats of that kind should yield relevant sources in eight. A team checks this by tracking how often links or sources are offered and how relevant they are, under the task metric named citation provision relevance.